**I counted five user profile actions. Complete?**

*Create, get, list, update, delete. That should be everything for user profiles on Claude Platform on AWS, correct?*

There is a sixth, for the enrollment URL route. The full set of IAM actions is:

```text
CreateUserProfile               POST   /v1/user_profiles
ListUserProfiles                GET    /v1/user_profiles
GetUserProfile                  GET    /v1/user_profiles/{id}
UpdateUserProfile               POST   /v1/user_profiles/{id}
DeleteUserProfile               DELETE /v1/user_profiles/{id}
CreateUserProfileEnrollmentUrl  POST   /v1/user_profiles/{id}/enrollment_url
```

Updates go through `POST`, on the same path as the read and the delete. All six actions are account-scoped. A statement whose `Resource` is a workspace ARN grants none of them, so use `Resource: "*"`.